# Worked example: a plugin marketplace maintenance tool in Rust

An administrator is writing a small command-line tool with the Anthropic Rust SDK. It needs to show the organization's plugin marketplaces, validate a marketplace repository and fetch the content of one plugin version. Every call is a beta method under `client.beta().organization()`.

The first command shows marketplaces. `plugin_marketplaces().list(PluginMarketplaceListParams)` requests `GET /v1/organizations/plugin_marketplaces` and resolves to `Page<BetaPluginMarketplace>`. For a detail view, the tool calls `retrieve(PluginMarketplaceRetrieveParams)`, a `GET` on `/v1/organizations/plugin_marketplaces/{marketplace_id}`. An edit command would call `update(PluginMarketplaceUpdateParams)`, a `POST` on that same path. Both resolve to `BetaPluginMarketplace`.

The second command validates. Because the input is a repository, the tool picks `validate_repository(PluginMarketplaceValidateRepositoryParams)`, which sends `POST /v1/organizations/plugin_marketplaces/validate_repository`. For an archive it would pick `validate_archive(PluginMarketplaceValidateArchiveParams)`, which sends `POST /v1/organizations/plugin_marketplaces/validate_archive`. The two methods share the return type `BetaPluginMarketplaceValidationReport`, so one function can handle the report from either.

The third command leaves the marketplace group and uses `plugins().versions()`. Its `download(VersionDownloadParams)` method requests `GET /v1/organizations/plugins/{plugin_id}/versions/{version}/content` and resolves to a `ByteStream`.

```rust
// validate_params: PluginMarketplaceValidateRepositoryParams
let report = client
    .beta()
    .organization()
    .plugin_marketplaces()
    .validate_repository(validate_params)
    .await;

// download_params: VersionDownloadParams
let content = client
    .beta()
    .organization()
    .plugins()
    .versions()
    .download(download_params)
    .await;
```